A principal investigator at a community hospital has just seen the sponsor's monitor leave. She asks what happens to the monitor's notes, and whether anyone looks at her site's data between these visits.

The clinical-trial-protocol skill in Anthropic's anthropics/healthcare repository answers both questions in its guidance for protocol Section 10.7. After each visit, the monitor prepares a monitoring visit report and submits it to the sponsor. The site receives the findings and responds to any issues, and corrective actions are followed up.

The second question concerns central monitoring. This is remote, real-time review of data in the eCRF (electronic case report form) for quality, consistency and patterns. It is risk-based, so it focuses on key data points, and it uses statistical methods to detect outliers, unusual patterns and potential fraud.